`~/.claude/plans/` is Claude's internal plan directory, and the Claude Cookbook's chief of staff notebook (Python) uses it as a safety net when other ways of capturing a plan from Claude Agent SDK plan mode (`permission_mode="plan"`) fail. Only the most recent file is read, and only if it is at most 5 minutes (300 seconds) old.

```python
import glob as glob_module
import os
from datetime import datetime

claude_plans_dir = os.path.expanduser("~/.claude/plans")
plan_files = sorted(
    glob_module.glob(os.path.join(claude_plans_dir, "*.md")),
    key=os.path.getmtime,
    reverse=True,
)
if plan_files:
    most_recent = plan_files[0]
    file_age = datetime.now().timestamp() - os.path.getmtime(most_recent)
    if file_age <= 300:
        with open(most_recent) as f:
            content = f.read()
```